Which number decides whether a crossword clue generator's new prompt ships? Its developer, working on the Claude API, has a pile of scores from eight tuning rounds and a winner that sits slightly above the starting version.

In `/claude-api hillclimb`, which improves an app against a fixed eval, the result is one thing: the delta in test score from baseline to the winning round. The test split is the held-out set of cases whose transcripts were not read while iterating. The headline gives the baseline test score and the winner's test score, each with a confidence interval, and then the delta.

If the two intervals overlap, or a paired test over cases isn't significant, the delta is within noise of zero. In that case the report says so plainly and recommends not merging, even though the winning clue prompt shows the higher raw number.